# Decision guide: what does this review notice ask of us?

Anthropic's notices to an organization are available from `GET /v1/compliance/review/notices` in the Claude API's beta Compliance API. Four questions sort a notice, and each is answered by a field of the notice object.

**What is it about?** Look at `case_ids`. It lists the review cases (`rvc_...`) that the notice concerns. An empty array means that the notice is about the whole organization.

**What kind is it?** Read `kind.type`.

| `kind.type` | What Anthropic is doing | Where to look next |
|---|---|---|
| `response_requested` | Asking you to respond to cases | The cases in `case_ids` |
| `question` | Asking the organization a question | `message`, which explains how to reply |
| `warning` | Warning the organization | `message`, which explains how to reply if an answer is needed |
| `action_taken` | Reporting an action, such as a suspension | `kind.action`, then `message` for reply instructions if an answer is needed |

**Which action was taken?** For `action_taken`, the `action` object has its own `type`. A value of `warning_letter` means that Anthropic emailed the organization a warning. A value of `organization_banned` means that Anthropic suspended the whole organization. With `other`, only the notice's `message` names the action, so the text has to be read.

**When is an answer due?** The `respond_by` field gives the time by which Anthropic asks for an answer, and it is null when there is no deadline. Two cautions apply. Missing that time changes nothing on a case. The time to respond to a case can also end before `respond_by`, so the field is no guarantee that a case still accepts a response until then.